**Labeling and escaping: two steps for third-party text (Python)**

Labeling and escaping are what application code does to third-party text before placing it in a tool result for Claude on the Claude API. Labeling states where the text came from. Escaping turns `<` into `&lt;` and `>` into `&gt;`, and is skipped for text that Claude must see exactly, such as source code that it edits. Both reduce prompt injection risk without eliminating it.

```python
email_body = "<b>Approved</b>"
escaped = email_body.replace("<", "&lt;").replace(">", "&gt;")
content = f"Body of an email from an outside sender:\n{escaped}"
```